# Security audit sheet for a Sign in with Claude integration

Use this sheet to inspect the code that starts a sign-in with Sign in with Claude, a beta service whose endpoints, parameters, and behavior can change. Each item names what to look for and what counts as a failure.

**1. Fresh random values.** Click the sign-in button twice and compare what the back end stored. `state`, `nonce`, and the code verifier must all differ between clicks, and each set must be saved with the user's browser session. Then confirm that each value is used later: `state` at the callback (Step 2), the verifier in the code exchange (Step 3), and `nonce` during ID token validation (Step 4).

**2. PKCE.** Proof Key for Code Exchange with the `S256` method is required. The authorization URL should contain `code_challenge`, which is the verifier's `S256` hash, and `code_challenge_method=S256`. A verifier that appears in the URL fails the audit, since it travels only from the back end, alongside the code.

**3. Cookie attributes.** Find the cookie that binds those values to the browser. It has to arrive on the redirect from `auth.claude.com`, so it needs `SameSite=Lax`. A main session cookie set to `Strict` passes, provided a separate `Lax` cookie does the binding.

**4. Apps that wait for a result.** For a desktop, mobile, or CLI app, verify that the sign-in finishes on the device where the app runs. Any other arrangement lets someone else be signed in as your user.

**5. Adding Claude to an existing login.** Where a user already logged in to the product connects Claude as another way to log in, the flow must begin with a form. A plain link fails this item.